**Lecture notes: picking a `max_tokens` value for agentic work on the Claude API**

*1. What the parameter is for.* `max_tokens` is the ceiling on a response's output. Its proper role is a backstop, and the evidence is against using it to tune cost. When Anthropic ran coding tasks under a tight cap, a large share of attempts were cut off and few of those were solved. Each attempt was cheaper, yet solves dropped in proportion, which left the cost per solved task no better.

*2. Finding the number.* The order of lookup matters:

- Open the Effort parameter documentation and read the section for the target model. If it recommends a `max_tokens` value, that value applies.
- With no recommendation there, use 64,000. The same figure is the published starting point at `xhigh` or `max` effort, effort being the setting that scales how much the model thinks.
- Where a single cut-off attempt is costly, go higher, up to the model's maximum output.

For a model that accepts `xhigh` and has no recommendation of its own, the relevant request fields are:

```json
{
  "max_tokens": 64000,
  "output_config": {"effort": "xhigh"}
}
```

*3. Delivery.* Responses allowed to grow this large should be streamed, whether the cap is 64,000 or the model's maximum.

*4. When the ceiling is hit anyway.* The response reports `stop_reason: "max_tokens"`. Because the model has no view of the cap, the output breaks off partway through a thought. The harness should score that attempt as failed, and it should not retry with an unchanged cap.